# Architecture Decision Record: Plugin Tools for a Help Desk on Microsoft Foundry

**Status:** accepted.

**Context.** Our Python help desk runs Claude on Microsoft Foundry. An administrator can enable a plugin while a long support conversation is open, and the plugin brings a tool whose definition was unknown when the conversation began.

**Rejected: rewriting `tools`.** That array is the very front of the prompt prefix, so changing it invalidates the entire prompt cache. It also invalidates earlier thinking blocks, and sending those back returns a 400 on Claude Sonnet 5.6.

**Rejected: adding by reference.** A `tool_reference` can name only a tool declared in `tools[]` beforehand, which we cannot do for a plugin that does not exist yet.

**Decision.** Use mid-conversation tool changes (beta) with the header `inline-tools-2026-09-15`. Microsoft Foundry accepts it, as do the Claude API, Claude Platform on AWS and Claude Models on Google Cloud (Anthropic managed). It covers additions and removals, and an addition may carry the whole definition:

```python
{"role": "system", "content": [
    {"type": "tool_addition", "tool": {"type": "tool_definition", "definition": {
        "name": "lookup_asset", "description": "Call this when the user gives an asset tag",
        "input_schema": {"type": "object", "properties": {"tag": {"type": "string"}}},
    }}},
]}
```

**Model.** We chose Claude Sonnet 5.6, because Claude Sonnet 5 is excluded from the feature. The other supported models are Claude Sonnet 5.5, Haiku 5.5, Opus 4.8, Opus 5, Opus 5.5, Opus 5.6, Fable 5, Fable 5.1, Fable 5.2, Mythos 5, Mythos 5.1 and Mythos 5.2.

**Consequences.** `tools[]` stays as first sent and the cached prefix survives. The computer use and browser use tools cannot be defined by value during the beta, so they must be declared and added by reference. Bedrock Mantle and Vertex lack this header.